At a public library's weekend workshop, a volunteer is helping visitors set up their pocket computers on laptops that have no version control tool on them. He wonders whether each laptop needs one added first. It does not. The `/maker-setup` command of the cwc-makers plugin, in the anthropics/claude-plugins-official repository, onboards a Cardputer-Adv and covers the case where `git` is missing. It tells Claude not to install `git` and to download the GitHub tarball of moremas/build-with-claude instead. A tarball is a single archive file that holds the repo's contents. The command's stated reason is that `curl` and `tar`, the tools for downloading and unpacking, ship out of the box with macOS, Linux and Windows 10+. The files still end up in a `build-with-claude/` directory under the current working directory. This route applies only when `git` is not available.